# Decision guide: Code Review, `claude_args` or `settings`

Teams that bring Claude Code to GitHub pull requests choose a product first. If they choose the Claude Code GitHub Action, they then decide where each option goes.

**You want automatic pull request review and no workflow file to look after.** Use Code Review. It reviews every pull request automatically, and you don't write a workflow for it.

**You want Claude to answer `@claude` mentions, turn issues into pull requests, or run a prompt on GitHub events.** Use the Claude Code GitHub Action, `anthropics/claude-code-action`, which you configure through workflow files in your repository.

With the action, configuration is split among the step's `with:` inputs:

* **The option exists as a Claude Code CLI argument.** Put it in `claude_args`. That input takes any CLI argument, and you write all of them in one string.
* **You want to pre-approve tools with a flag.** Add `--allowedTools` to `claude_args`, followed by the tool names separated by commas. The hyphenated spelling `--allowed-tools` is an alias that works too.
* **You want to pre-approve built-in tools through settings.** Add a `permissions.allow` rule to the `settings` input. This input holds Claude Code settings, either as a JSON string or as the path to a settings JSON file.

Setting up the action, by quick setup or manually, requires admin access to the repository.